A local Claude Code session that doesn't report the Claude Enterprise HIPAA configuration has three causes to rule out, in a set order. First comes the sign-in or connection: an `API provider` line, an `Anthropic base URL` line, or an `Organization` line that doesn't show your organization points there. Next, consider whether the organization policy fetch was blocked. Last, find out from the Primary Owner if the configuration has been applied at all. The symptom and the account lines appear in the output of `/status`, where `HIPAA` should be listed.